**We tidied up our service accounts yesterday, and now every customer refresh fails with `unauthorized_client`. Will it clear if we keep retrying?**

Check whether the cleanup touched the operator service account of your Linked billing app (Claude Platform OAuth, beta). That is the service account that manages your user profiles and, by default, can bill linked customers. If it was changed or archived, every refresh of a working customer token at `auth.claude.com` gets `unauthorized_client`, and sending the refresh again can't help.

This differs from the usual `unauthorized_client`, where `error_description` typically names a cause such as a missing default workspace or `offline_access` no longer on the app. For those causes you fix the setting and resend. With a changed or archived operator service account, more retries produce the same error.